Retaining an audit trail for Claude Desktop on third-party (3P) calls for the OpenTelemetry export to the organization's own collector. The on-device log of a Claude tab session doesn't outlive that session: deleting the session makes the app delete the log too. Under the default behavior, a session remains until its user removes it, so the user's action also ends the record. That session-bound file is the session audit log, `audit.jsonl`.